**Claude desktop app installers for macOS and Windows**

The Claude desktop app, which contains Claude Code in its Code tab, has one macOS download: a universal build that runs on both Intel and Apple Silicon. On Windows, the standard download serves x64 processors and also ARM64 processors running Windows 11. One combination falls outside it. A machine with an ARM64 processor on Windows 10 must use the separate ARM64 installer.